Three tools appear on the Claude marketplace page for Seismic. One is `generate_livesend_link`. The other two have generative search in their names: `generative_search_for_answer_or_summary` and `generative_search_for_retrieving_contents`. Together these make up the tool list of the Seismic MCP Connector for Claude, the plugin that connects Claude to Seismic MCP and, by its listing's account, gives Claude scoped access to Seismic.